Among the paths related to user profiles on the Claude API, one is for an organization that accepts a dedicated set of terms and then makes an offering available to the customers who reach Claude through its product or platform, called end customers. The offering is Enterprise Frontier Safeguards, abbreviated EFS, and the terms that the organization accepts are the EFS terms.